# Review notes: pull request filters for a Claude Code scheduled task

A teammate proposed these filters for the GitHub trigger of a Claude Code cloud scheduled task, a saved prompt that runs in the cloud (formerly a routine, in research preview). The goal was to review any hotfix PR that targets `main`.

| Field | Operator | Value |
| :- | :- | :- |
| Base branch | equals | `main` |
| Title | matches regex | `hotfix` |

**The combination is right.** All filter conditions must match before the task triggers, so two rows mean "targets `main` and has a matching title."

**The title row is wrong.** The `matches regex` operator tests the whole field value and doesn't search for a substring. The pattern `hotfix` matches a title that is exactly `hotfix` and nothing else, so "Apply hotfix to login" would be missed. Either change the pattern to `.*hotfix.*`, or switch the operator to `contains` with the value `hotfix`. The second option does literal substring matching with no regex syntax, and I recommend it here.

**What else is available.** Each filter pairs one field with one operator. The operators are equals, contains, starts with, is one of, is not one of, and matches regex. The fields are Author (the GitHub username), Title, Body (the description text), Base branch (where the PR is going), Head branch (where it comes from), Labels, Is draft, and Is merged.

**Combinations to borrow from:**

- Base branch `main` with head branch contains `auth-provider` routes authentication PRs to a focused reviewer.
- Is draft set to `true` runs the task while the PR is still a draft.
- Labels include `needs-backport` starts a task that ports changes to another branch only after a maintainer tags the PR.